Members of an investment club kept arguing about one stock. Half were optimistic, half were gloomy, and Henrik, the club secretary, wanted a structure that put both views and a middle view side by side. He found it in the Daloopa plugin for Claude, which includes a skill named bull-bear. The listing in the Claude marketplace describes it as a "Bull/bear/base case scenario framework for a given company." A bull case is the optimistic scenario, a bear case is the pessimistic one, and the base case sits between them. Although the name mentions only two, bull-bear covers all three. It works on a given company, so Henrik could point it at the single stock under dispute. The skill is one of six in the Daloopa plugin.